**My `claude -p` job on a third-party provider has no permission mode set. Which one does it start in?**

Auto mode, as of Claude Code 2.1.285. That release changed `claude -p` and Python Agent SDK sessions that run on third-party providers, or with telemetry off, so that they start in auto mode when no permission mode is configured. This matches how interactive sessions behave. Passing `--permission-mode` still overrides it.

A related change came in the same version. The one-time offer to make auto mode your default permission mode began to show on third-party providers and with telemetry off as well, in cases where your user settings default to another mode.